**Q: Part of our site sits behind a CAPTCHA. With AI getting so good at those puzzles, should I assume Anthropic's crawlers just solve it and carry on?**

That assumption is wrong. Anthropic's bots, which are ClaudeBot, Claude-User and Claude-SearchBot, respect anti-circumvention technologies, and CAPTCHAs are the specific example Anthropic gives: it will not attempt to bypass a CAPTCHA on the sites it crawls.

Keep in mind that a CAPTCHA is not the way to opt out. If you want an Anthropic bot to stop crawling your site, that requires changing your robots.txt file, for example with `User-agent: ClaudeBot` followed by `Disallow: /`, repeated for every subdomain you want excluded.